# How to retrieve a Managed Agents session on Amazon Bedrock with curl

The beta Claude API includes an endpoint, Get Session (Amazon Bedrock), that fetches a single Managed Agents session running on Amazon Bedrock. It is a `GET` request to `/anthropic/v1/sessions/{session_id}`.

**1. Find the session's identifier.** The path parameter `session_id` is a string that uniquely identifies the session you want. An example value is `sesn_011CZkZAtmR3yMPDzynEDxu7`. Store it in `SESSION_ID`.

**2. Set the region.** The request below goes to a regional host, `https://bedrock.$AWS_REGION.amazonaws.com`, and the region appears again in the signing string, so one `AWS_REGION` variable serves both places.

**3. Supply AWS credentials.** The call is signed with AWS SigV4. The `--aws-sigv4` option takes `aws:amz:$AWS_REGION:bedrock`, `--user` takes the access key ID and the secret access key joined by a colon, and the session token travels in the `x-amz-security-token` header.

**4. Send the request.**

```bash
curl https://bedrock.$AWS_REGION.amazonaws.com/anthropic/v1/sessions/$SESSION_ID \
    -H 'anthropic-version: 2026-10-21' \
    -H 'anthropic-beta: managed-agents-2026-04-01' \
    --aws-sigv4 "aws:amz:$AWS_REGION:bedrock" \
    --user "$AWS_ACCESS_KEY_ID:$AWS_SECRET_ACCESS_KEY" \
    -H "x-amz-security-token: $AWS_SESSION_TOKEN"
```

**5. Read the result.** A 200 response carries a `BetaManagedAgentsBedrockSession` object, the API's representation of a Managed Agents `session` on Amazon Bedrock. Its `type` field reads `"session"`, and its `id` field holds the session's identifier.